**Q: What's the quickest way to install Anthropic's `ant` CLI? I have a Mac and a Linux box.**

One curl command covers both machines. It installs `ant`, the command-line tool for the Claude API, on macOS, Linux, and Windows Subsystem for Linux (WSL):

```bash
curl -fsSL https://platform.claude.com/install/ant.sh | sh
```

On the Mac you have a second choice, Homebrew, which installs from Anthropic's tap:

```bash
brew install anthropics/tap/ant
```

The Homebrew route is the macOS option, so use the curl script for your Linux box. After installing either way, you can sign in with `ant auth login`.